Tomer Aharon and Gal Dubinski are the two founders whose public work inspired a pair of AI-simulated perspectives on marketing. Neither of them takes part, so what a user receives is a simulation and not advice from the founders themselves. The perspectives come from Marketing Brain - SaaS, eCommerce & Sales, a plugin that Poptin publishes in the Claude marketplace on claude.com.